An interactive fiction game built in PHP sends Claude Opus 5.6 a story transcript that grows with every player move. To get repeated text reused, the developer wrote a helper that walks the request, finds the final piece of content and attaches a marker to it. The helper needs fixing whenever the request layout changes.

Prompt caching on the Claude API has a built-in way to do this placement. A cache marker is normally written on an individual block, as `'cacheControl' => ['type' => 'ephemeral']`. In the Anthropic PHP SDK, `$client->messages->create(...)` also accepts a top-level `cacheControl:` argument, passed alongside `model:`, `maxTokens:` and `messages:`. With it, the marker is placed automatically on the last cacheable block of the request.

That is the job the helper was doing by hand, so the developer can delete it and pass the top-level argument on each turn.